A fleet-maintenance software vendor uses Claude Models on Google Cloud (Google managed). Its developer configures encryption keys and buckets for a whole Google project, then reuses the same token for one user profile and wonders why the scope needs to differ.

Both calls are sensitive actions in a Claude Console organization, meaning requests to send with a short-lived access token, here because they change where data is stored or how it's protected. The project-level Admin API request uses a token with the `org:admin` scope:

```
POST /v1/organizations/providers/google/projects/{project_number}/data_controls
```

Setting the keys or buckets for a single user profile uses a path outside `/v1/organizations`:

```
POST /v1/user_profiles/{user_profile_id}/providers/google/data_controls
```

For this second request, the token needs the `user:developer` or `workspace:developer` scope instead of `org:admin`. The developer should therefore pick the token's scope according to which path is being called.